A backend developer, Marta, is migrating a large codebase with Claude Code, and the session keeps running out of room right after it tidies itself up. The error on screen is `Autocompact is thrashing: the context refilled to the limit...`, which means that automatic compaction succeeded but the context refilled immediately several times in a row. She wonders whether the session can be given more space.

One of the recovery steps does that by raising the auto-compact window. At the Claude Code prompt she checks the current value:

```
/autocompact
```

If Claude Code shows `auto (400k tokens)`, she raises the window to 1M:

```
/autocompact 1M
```

Then she resends her prompt. This step applies when the displayed value is `auto (400k tokens)`. Other recovery steps include reading the large file in chunks, running a focused `/compact`, or using a subagent.